**`--exec-path` and the `command` hook change the session version**

`--exec-path` or a `command` hook can make a Claude Code self-hosted runner start a Claude Code binary other than its own. When that happens, sessions run the version of that other binary rather than the runner's. Whenever you update the runner, update that binary as well. Self-hosted environments, which run cloud sessions on runners inside your network, are in public beta on Team and Enterprise plans.